**Worked example: checking device research in the clinical-trial-protocol skill**

Anthropic's clinical-trial-protocol skill, in the healthcare plugin of the anthropics/healthcare repository, includes this sample of status output for a medical device:

```
🔍 Searching Product Classification Database...
✓ Found: Product Code "GEX", Class II, 21 CFR 876.1500
🔍 Searching 510(k) Database for predicates...
✓ Found 12 cleared devices (filtering to top 5)
```

Comparing the sample with the skill's device quality checks shows what is settled and what is still open.

The first result satisfies two checks: the device classification (Class I, II or III) and the product code. Classification matters because, in the skill's words, it "determines pathway and requirements". The pathway must be recorded as 510(k), De Novo, PMA or Exempt.

The second result concerns predicate devices, which the skill calls critical. A 510(k) needs 3-5 predicates identified, so filtering to the top 5 fits the range. A device on another route would need De Novo or PMA precedents.

Three device checks remain. Because this device is Class II, Special Controls must be covered. An IDE (investigational device exemption) risk determination of SR or NSR, meaning significant or nonsignificant risk, is needed together with its rationale. The clinical data requirements must also be understood.

The device research must also pass the checks that apply to every intervention: at least 3-5 similar trials identified, study designs that suit the intervention type, clear primary endpoint recommendations, sample size considerations, FDA guidance relevant to the intervention or indication, realistic duration recommendations, and population criteria that are specific enough.